**Can Claude Duet actually buy things for me now, or does it only suggest them?**

It can pay for them, provided you approve each purchase. On October 21, 2026, the Claude changelog announced that Claude Duet can pay with Link, which is Stripe's digital wallet. The entry was labeled Beta, so the payment ability was released as a beta feature. You connect Link to Claude Duet to get started, and from then on Claude Duet can pay for purchases that you approve. The changelog's own wording is that Claude Duet "can now pay with Link, Stripe's digital wallet, for purchases you approve." Availability is limited to Pro, Max, and Ultra plans in the US, with a US payment method.